**Comparison: What Four Claude for Manufacturing Skills Read**

Four skills in the Claude for Manufacturing plugin on the claude.com marketplace differ in the occasion they serve and the material they take in. The inputs below come from the plugin's listing and are not complete inventories.

| Skill | Occasion or job | Inputs include |
|---|---|---|
| `customer-inquiry-intake` | A customer RFQ (request for quotation) has arrived | A PDF drawing package, a 40-line spreadsheet, a portal export, a phone photo of a marked-up print, or a forwarded thread |
| `breakdown-diagnosis` | A machine goes down | The pre-failure sensor window, the asset's maintenance history with technicians' free-text close-out notes, photos of what technicians can see |
| `breakdown-to-next-report` | Carrying a breakdown through to a diagnosis in the next day's production report | The sensor window, the maintenance history and its free-text close-out notes |
| `data-consolidate` | Building one working dataset | Scheduled exports and connector data |

The two breakdown skills share inputs. Both read the sensor window (the readings leading up to the failure) and the written maintenance record. What sets `breakdown-to-next-report` apart is its reach: it runs the whole chain from the stoppage until the diagnosis appears in the following day's report.

For `customer-inquiry-intake`, the material originates with the customer, and the skill reads the request in whatever shape it came.

By contrast, `data-consolidate` works on the plant's own records. It joins ERP (enterprise resource planning) items from NetSuite or Infor M3 with sales orders, production work orders, purchase orders, inventory and routings, among other data.